# How to Assemble a Zoom Scribe Batch Job Request

A batch job in Zoom AI Services Scribe, Zoom's transcription API, is submitted with `POST /aiservices/scribe/jobs`. These steps use the field names given in the Scribe API reference of the partner-built Zoom plugin for Claude.

1. **Start with the three required top-level fields.** They are `input`, `output` and `config`.
2. **Fill in `input`.** Set `mode` to `SINGLE`, `PREFIX` or `MANIFEST`, and set `source`, which is `S3` in the current spec. The object also takes `uri`, `manifest`, two filters and AWS credentials.
3. **Fill in `output`.** It takes `destination`, `uri`, its own `auth.aws.*` credentials and a `layout` of `SINGLE`, `PREFIX` or `ADJACENT`.
4. **Add optional fields as needed.** These are `reference_id`, `notifications.webhook_url` and `notifications.secret`.
5. **Check the counts.** The reference observed these limits in Zoom's sources: a manifest, which lists file URIs, holds at most 1000 of them, and `include_globs` and `exclude_globs`, which hold wildcard filename patterns, take at most 10 items each.
6. **Send the request and read the reply.** The response keys are `job_id`, `state` and `submitted_at`.

The outline below shows where each field sits, with the subfields of `config` left out:

```text
input                        (required)
  mode                       SINGLE | PREFIX | MANIFEST
  source                     S3
  uri
  manifest
  filters.include_globs
  filters.exclude_globs
  auth.aws.access_key_id
  auth.aws.secret_access_key
  auth.aws.session_token
output                       (required)
  destination
  uri
  layout                     SINGLE | PREFIX | ADJACENT
  auth.aws.*
config                       (required)
reference_id                 (optional)
notifications.webhook_url    (optional)
notifications.secret         (optional)
```